**Q: I'm curious what ordinary people end up doing with Genspark. Any uses the company didn't see coming?**

Anthropic's Genspark customer story lists three use cases that users invented and nobody at Genspark had planned for. A New York real estate analyst produced investor pitch decks in hours, work that used to take weeks of multi-person research, and started winning contracts away from larger firms. CEOs in the Japanese seafood industry used Genspark to analyze domestic demand and source new leads. And one customer used Genspark's agent to resign from a job that he found too uncomfortable to quit in person. Genspark's AI workspace is built around the Super Agent, which uses Claude to coordinate more than 150 tools.